A support ticket reaches Noor, who maintains a Model Context Protocol (MCP) implementation with authorization over HTTP. One partner's sign-in fails because their client names the target server in capital letters, as `HTTPS://MCP.EXAMPLE.COM`, and her code refuses anything that is not lowercase.

The address in question is the canonical URI, the identifier of an MCP server that clients send in the `resource` parameter of authorization and token requests. In the MCP authorization specification (version 2026-07-28), the canonical form uses lowercase scheme and host components, as in `https://mcp.example.com`. Implementations SHOULD nevertheless accept uppercase scheme and host components for robustness and interoperability.

Noor relaxes her check for those two components and suggests that the partner send lowercase. The tolerance concerns the server's URI only: a client comparing the `iss` issuer parameter MUST NOT fold scheme or host case.